The **Medium risk** level is the quieter of two results from risk detection, which reviews agent sessions in self-hosted Claude Managed Agents. A session at this level is flagged, and no email is sent. The **High risk** level does more. Such a session is flagged, and it goes in the email after a daily check, provided email is set up. It also counts toward automatic pause, which lets risk detection pause an agent, but only if the session was created in the last 24 hours.